# Code Review: `includeContext` in a New MCP Server

**Change under review.** A new Model Context Protocol (MCP) server sends `sampling/createMessage` requests and sets this field:

```json
"includeContext": "allServers"
```

**Author's note.** "I remember this value being only soft-deprecated, which sounds milder than deprecated, so I kept it."

**Reviewer's comments.**

1. The memory is accurate for an earlier period. When SEP-2596 was written (created 2026-04-17), `"thisServer"` and `"allServers"` were both labeled "soft-deprecated" in `sampling/createMessage` and in `schema.ts`, with the note that they "may be removed in future spec releases."

2. The milder category no longer exists under that SEP. It retires the term "soft-deprecated" and reclassifies the existing uses in the specification as Deprecated, one of three feature states alongside Active and Removed. Switching to `"thisServer"` would not help, since it carried the same label.

3. Deprecated has a set meaning. The feature is still in the specification, but removal is scheduled and a migration path is documented. Because this server is a new implementation, the rule that applies is that it SHOULD NOT adopt the feature. An existing server that already sends these values falls under the other rule: it SHOULD migrate before the earliest removal date.

4. The transport deserves the same check. At the time of the SEP, the Streamable HTTP backwards-compatibility guidance described the HTTP+SSE transport as "deprecated", though it stated no removal date.

**Requested change.** Drop the dependency on `"allServers"`. SEP-2596 is preserved as a historical record, so confirm the present state of these values and their migration path in the current MCP specification and its changelog.